Twenty-four tools, named with seven different prefixes, make up one tool list in the Claude marketplace. Nine of the names begin with `get_`, seven with `use_`, three with `manage_` and two with `search_`, while `query_`, `render_` and `run_` each start a single name. That list of 24 belongs to the Amplitude connector, which lets users search, access and get insights on their Amplitude data.